Tomás builds internal tools on Windows and spends his day in PowerShell. He copies an install line for a Claude Code add-on, presses Enter, and reads `The term '/plugin' is not recognized as the name of a cmdlet`. His first guess is that some Windows component is missing.

The error appears because `/plugin` is a Claude Code command, not a program, so PowerShell has nothing by that name to run. Either of two approaches works. He can run `claude` and then type `/plugin` at the Claude Code prompt. He can also install the plugin in PowerShell without starting a session:

```shell
claude plugin install <plugin>@<marketplace>
```

The `<marketplace>` placeholder stands for the catalog that Claude Code installs the plugin from. Bash and Zsh report their own form of this error for the same mistake.